**Q: I assumed Courtroom5 was a research aid for law firms, since hardly anyone goes to civil court alone. Have I got that right?**

No, the stated audience is the opposite one. According to its listing in the Claude marketplace, Courtroom5 "provides legal guidance to the 80% of civil litigants who appear in court without an attorney." The plugin is aimed at those self-represented litigants, meaning people who handle a civil case on their own. The 80% figure is the listing's claim, and by that figure going without an attorney is the common situation among civil litigants, not a rare one. The listing also describes Courtroom5's intended users as people priced out of legal representation, such as defendants in debt collection lawsuits.